`input_transformations` is an array in Claude API responses that intermediaries must not keep to themselves. A library, proxy or gateway relaying other people's requests should return it to the caller. This is one of several pass-through duties that come with Claude models with preserved thinking. The others include returning thinking blocks whose text is empty and forwarding the `anthropic-beta` header and `thinking.block_binding` unchanged.